A game studio's localization helper began as a Messages API loop on Claude Opus 5.5, where translators could read a short note before each file was opened. The team is rebuilding it on Managed Agents and cannot find where to copy the setting that made those notes appear.

No such place exists. The notes are progress updates, which Claude writes between tool calls, and they are shown through `thinking.display`. An agent in Managed Agents has no `thinking` field, so it has no display setting either. To follow an agent's progress there, the studio uses session events.

If the status notes are a requirement, the helper stays on the Messages API, the only API that offers the setting. There it is in beta: each request sets `thinking.display` to `"updates"` and sends the beta `thinking-display-updates-2026-08-18`.